**Q: I've heard srt-proxy kills stalled tunnels after roughly five minutes, but that a fully sent request can keep waiting on a slow server. Do I have that right?**

You do. In `srt-proxy`, the standalone proxy mode of Anthropic's Sandbox Runtime, a stalled tunnel (a TLS-terminated CONNECT) is closed 300 to 360 seconds after anything last moved on it. The deadline covers a request that is not all in, a request that is held back, and a response that its client leaves. A request that has arrived whole is treated differently: it may wait for its response. The stall deadline is one of the limits on how long a tunnel holds its slot with no request moving.